**Decision guide: keep it in support or escalate?**

This guide follows the customer-escalation skill in the customer-support plugin of Anthropic's anthropics/knowledge-work-plugins repository.

**Establish the facts first.** The skill's opening step tells Claude to settle five questions:

- What is broken or needed?
- Who is affected: particular customers, a segment, or all users?
- How long has the issue lasted?
- What has already been tried?
- Why should it be escalated now?

Claude is then told to check the answers against the skill's "When to Escalate vs. Handle in Support" criteria to confirm that escalation is warranted.

**Keep the issue in support when one of these describes it.** According to the skill, support should handle an issue itself in these cases:

- A documented solution or known workaround exists.
- The problem is one of configuration or setup, and support can resolve it.
- The customer needs guidance or training rather than a fix.
- The issue is a known limitation that has a documented alternative.
- Earlier, similar tickets were resolved at the support level.

**Use the skill to build an escalation in cases such as these.** Its description names four triggers:

- A bug requires engineering attention beyond normal support.
- Multiple customers have reported the same issue.
- A customer is threatening to churn, meaning to leave.
- The issue remains unresolved past its SLA (service-level agreement).

**Choose a destination.** When escalation is confirmed, the skill has Claude select one of five targets: L2 Support (senior support staff or technical support specialists), Engineering, Product, Security, or Leadership.